Enabling the computer use tool in your own product calls for two steps beforehand. Tell end users about the relevant risks, and obtain their consent. The tool gives Claude screenshot capabilities and mouse and keyboard control of a desktop, and its risks are distinct from those of standard API features, more so when it interacts with the internet.